Data can end up in the wrong place if production requests begin too early in a new Enterprise Frontier Safeguards (EFS) workspace on Claude Platform: while the bucket change is still pending, Sealed Safety Data might go to Anthropic-managed storage. Confirming that change comes before real traffic. The other check is on the Claude Console's Workspaces page, where either **My organization (approved user profiles only)** or **My organization** should appear for **Case review by** in the side panel.